A freelance translator receives a 40-page PDF manual and needs to find where a particular product term appears, then read the surrounding passages. She wants to know whether a PDF plugin for Claude has tools for finding and reading content, or only for marking it up.

Nutrient PDF Editor, a plugin in the Claude marketplace, lists five tools for searching and reading a PDF:

- search_exact_text
- read_document_information
- read_page_info
- get_page_image
- read_text

For her term lookup, the relevant tool by name is search_exact_text, and read_text is the one for reading text. The others concern information about the whole document, information about a page, and a page's image. These five belong to the plugin's total of 16 tools, and she gets them by choosing "Add to Claude" on the plugin's marketplace page.